**Doesn't "Installation was killed before it could finish" always mean I ran out of memory? Mine never mentions memory at all.**

No. The Claude Code install script for macOS and Linux prints that message whenever the `claude install` step is terminated by a signal, whatever the reason, and it fills in the actual exit code: `Installation was killed before it could finish (exit code <N>)`.

The out-of-memory explanation is added in just one case: exit code 137 on Linux, which means SIGKILL and on a low-memory host usually comes from the kernel's out-of-memory killer. For any other fatal signal the script leaves that explanation out, and it also omits it for exit code 137 on macOS. Read the code in parentheses, because the right fix depends on it and on your operating system.